**Why keyword lists give way to AI classification**

Fewer false positives, better judgments about urgency and category, handling of nuanced language and context, and freedom from brittle keyword matching are the benefits claimed for AI classification of email in Anthropic's email-agent demo. On those grounds, Claude is told that listeners, the TypeScript files that react to email events, should rely on AI by default. The one exception is a filter that depends purely on identity, such as who sent the message. This rule comes from the listener-creator skill in the claude-agent-sdk-demos repository, and the call it prescribes is `context.callAgent()`.